**GitLab plugin marketplaces in Claude Code 2.1.232**

Plugin marketplaces, the sources from which Claude Code installs plugins, gained GitLab support in version 2.1.232. A bare `gitlab.com` repository URL, including one with nested subgroups, began cloning the way a `github.com` URL does. The install command changed in that release too:

```
/plugin install plugin@marketplace
```

It now refreshes the marketplace before installing, so a newly published plugin installs without a manual marketplace update.